In March 2026, a researcher named Anil opened Claude Code after an update and could not find the highest effort option he used to pick. The persistent indicator was gone as well, and small circles appeared instead. Effort is the level he sets for how the model works on his requests.

Claude Code 2.1.72 (March 10, 2026) simplified the effort levels to low, medium and high and removed max. The levels got new symbols (○ ◐ ●), and a brief notification replaced the persistent icon. To return to the default, Anil could run:

```
/effort auto
```

The next day, Claude Code 2.1.73 (March 11, 2026) made `/effort` work while Claude is responding, matching the behavior of `/model`, so he no longer had to wait for a reply to finish before using it.